What happens next when a web search that Claude ran internally fails on the Claude API? Most of the time Claude keeps going, either by trying another approach or by explaining the situation to the user. Your application sends no error result, since the API has already returned the error inside the tool's result block. This is the pattern for server tool errors, and it holds in most cases, not in every one.